# Walkthrough: sending back a Claude API turn that contains a `fallback` block

Suppose a Claude API assistant turn arrives with these content blocks, and the application must replay it in the next request:

```
1  thinking
2  tool_use      (client-side)
3  fallback
4  thinking
5  thinking
6  tool_use      (no tool_result yet)
```

Replayed thinking is subject to the preserved-thinking *prefix check*, which confirms that the conversation before each `thinking` block is unchanged.

**Blocks 1 and 2.** These come before the final `fallback` block, so they are left out. The rule covers `thinking`, `redacted_thinking`, client-side `tool_use` and unpaired `server_tool_use` blocks in that position; Anthropic's refusals and fallback guidance gives the complete list. The omission starts the first time the turn is sent back, and done that way it does not fail the prefix check.

**Block 3.** The `fallback` block stays where it appeared.

**Blocks 4 and 5.** Nothing separates these two thinking blocks, so the API checks them together. An application that trims thinking must leave out both or neither.

**Block 6.** This `tool_use` is still waiting for its `tool_result`. A turn in that state should keep its thinking, which settles the choice for blocks 4 and 5: both stay.

The turn goes back as blocks 3, 4, 5 and 6.

If the next request names a different `model`, the prefix check is unaffected, because `model` is not part of the compared prefix. The change instead triggers the separate *model check*, which asks whether the current model reads blocks from the model that produced them and is reported as `model_binding_mismatch`.